**New to this. I want one friend to be able to text my Claude Code assistant over iMessage. Do I put their contact name somewhere in the config?**

Use their handle address instead of a name. A handle address is how iMessage identifies a sender: either a phone number in `+country` format or an Apple ID email.

In the iMessage plugin's `~/.claude/channels/imessage/access.json`, the top-level `allowFrom` key is an array of the handle addresses allowed to reach the assistant:

```jsonc
"allowFrom": ["+15551234567", "friend@icloud.com"],
```

For a phone number, keep the `+` and leave out spaces and dashes. The form matches what appears at the top of the conversation in Messages.app. Running `/imessage:access allow friend@icloud.com` adds a handle without hand-editing the file.